A restaurant group's bookkeeper has uploaded a supplier price list and is writing instructions that tell the agent where to open it. She needs to know at what location the file will appear inside the session's container.

In the `anthropic_beta_deployment` resource of the Anthropic Terraform provider, an uploaded file is attached through `resources.file`. It takes `file_id`, the ID of a previously uploaded file, and `mount_path`, the path in the container where the file is mounted. When `mount_path` is left out, it defaults to `/mnt/session/uploads/<file_id>`, with the file's own ID as the last part.

She can point her instructions at that default location or set `mount_path` to a path she picks. Within `resources`, the shape is:

```terraform
file = {
  file_id    = "<file_id>"
  mount_path = "<path in the container>"
}
```